Some Claude API calls return something the agent has to use before its session ends. When these calls must stop coming from code in a Claude Managed Agents (beta) `limited` cloud sandbox, your application takes them over: it validates the input and then makes the call. The mechanism for this is a narrowly scoped custom tool, run by the application and not by sandbox code.